**Q: Our tracer provider is registered, but the Anthropic Java SDK sends it nothing, and the Claude API gets no trace context. What's left to look at?**

Look at the version of `opentelemetry-api` that your project ends up using. In the Anthropic Java SDK, both symptoms point to the same cause: another dependency sets `opentelemetry-api` to a version below 1.57.0. You may see either one, meaning that spans don't reach the registered tracer provider (the OpenTelemetry object that creates spans and passes them to your exporter), or that trace context isn't sent to the API. Upgrading `opentelemetry-api` to 1.57.0 or later is the fix.